**I'd like a smoke test for my new Claude key, and this machine's Python project only has the OpenAI SDK. What's the shortest script?**

This script goes through Claude's OpenAI SDK compatibility layer, which lets the official OpenAI SDK test the Claude API:

```python
import os

from openai import OpenAI

client = OpenAI(
    api_key=os.environ.get("ANTHROPIC_API_KEY"),
    base_url="https://api.anthropic.com/v1/",
)

response = client.chat.completions.create(
    model="claude-opus-5-6",
    messages=[
        {"role": "system", "content": "You are a helpful assistant."},
        {"role": "user", "content": "Who are you?"},
    ],
)

print(response.choices[0].message.content)
```

Put your Developer API key from the Claude Console in the `ANTHROPIC_API_KEY` environment variable first. The `base_url` sends the call to the Claude API, `model` selects `claude-opus-5-6`, and the last line prints the reply text. With a personal or service account key scoped to the organization, also send the `anthropic-workspace-id` header on every request.